**Can I treat a customer's Claude OAuth access token as a general API key for their organization?**

No, on two counts. In the Claude Platform OAuth beta, the access token from a `billing:attribution` connection authenticates as your own app's operator service account, running in your app's default workspace. The API names that workspace setting `connection_token_workspace_id`. What ties the token to the customer is billing: a request that carries it to `/v1/messages` or `/v1/chat/completions` is charged to the customer of that connection.

It isn't general purpose either. The token is accepted only on a defined list of endpoints for calling Claude with a customer's access token, and every endpoint outside that list refuses it.